A sports journalist asks an AI assistant, with no tools turned on, who won a tournament final played last weekend. She gets no usable answer and wonders whether something is broken.

Nothing is broken. Claude Academy's AI Capabilities and Limitations course explains that everything a generative AI model knows comes from its training data, and that this knowledge is frozen at the knowledge cutoff, the point where the model stopped reading. Without tools, the model has no access to any information after that date, and a match played after the cutoff was never part of what it read.

She has two ways forward. She can paste the match report into the conversation so the model has the facts, or she can enable web search, which gives the model access to information it was never trained on.